`user_id` and `workspace_role` are the two body parameters of Create Workspace Member, a beta organization endpoint of the Claude API called with `POST /v1/organizations/workspaces/{workspace_id}/members`. `user_id` is a string containing the ID of the User being added. `workspace_role` sets the role that the new Workspace Member will hold, and it cannot be `workspace_billing`. A complete body looks like this:

```json
{
  "user_id": "user_01WxYzAbCdEfGhJkMnPqRsTu",
  "workspace_role": "workspace_admin"
}
```